Month-end figures at an event-planning agency refuse to reconcile. Its agent works in separate threads for venues, catering and transport, and the three thread costs added together differ from the session's total.

Nothing is missing from the data. On Claude Managed Agents (beta), retrieving a thread returns that thread's own `usage`, with `list_cost` (consumption priced at public list rates) and `active_seconds` (running time). Two things keep the thread costs from summing exactly to the session's `list_cost`: each thread's figure is rounded independently, and none includes the session's running-time cost.

Thread figures suit the question of which task was the expensive one. For judging how close the session is to its session budget, the hard spend cap, the agency should read the session's `usage.list_cost`, because the budget is enforced against the session figure.